The report of the early reachability audit, stage 2 of the attack-surface-analysis skill in the Claude Security plugin for Claude Code, gives numbers rather than adjectives. It states the entry points inventoried and the lines of code (LoC) reachable before each boundary, both absolute and as a percentage of core LoC, recording what was counted as "core". Where a boundary is configuration-created, both configurations are reported. It also gives items per boundary and per intent class, state-ordering findings by shape, and unintended-early and boundary-bookkeeping findings by boundary. Unproven items are listed separately.